**The `allowed-tools` field and how long it lasts**

`allowed-tools` is an optional field in an Agent Skill's SKILL.md frontmatter. It pre-approves the tools it lists, so Claude in Claude Code can call them without a permission prompt. The field suits skills that depend on the same handful of tools on every run. The approval is temporary: it covers the rest of the turn that invoked the skill, and the grant clears when you send your next message.